**Q: Fresh install, nothing cached, settings fetch fails. What does Claude Code do?**

A session that does start runs without server-managed settings (the ones configured in the claude.ai console), while endpoint-managed settings from MDM, the registry or a managed settings file still apply. Claude Code warns that no remote policy applies, both in interactive sessions and in Claude Desktop's Code tab.

If an endpoint-managed source sets `forceRemoteSettingsRefresh`, Claude Code exits instead of running that way. A session also may not start at all: on a Team or Enterprise claude.ai login saved by the CLI or the VS Code extension, Anthropic usually requires the organization's settings before a session can begin.